Mid-conversation system messages on Claude Platform add a system instruction partway through a conversation. The top-level system prompt is not changed, and neither is the cached prefix before the new message. Mid-conversation tool changes apply the same idea to tools: you offer or withdraw tools during the conversation without changing the tools array, so the cached prefix stays valid.